After each deploy, a spreadsheet copilot fires a copy of its normal request with the output length set to zero, hoping to have its long instructions cached before users arrive. The call fails with `invalid_request_error`. The copilot runs on a Claude 4.6 model with `thinking.type: "enabled"`.

That setting is extended thinking, accepted on the Claude API only on Claude 4.6 and earlier models and on Claude Mythos Preview. A cache pre-warm, meaning a `max_tokens: 0` request that only writes the prompt cache, should normally repeat the real traffic's thinking settings. Here it can't, because the API rejects `max_tokens: 0` combined with `thinking.type: "enabled"`.

Removing that setting from the pre-warm avoids the conflict but leaves it unmatched to real traffic. To learn whether it still helps, check `cache_read_input_tokens` on the first real request.